**Q: We blocked deleting in the Claude for Outlook manifest, and it worked. Later a colleague turned off an unrelated feature in the Enterprise Admin Console, and now Claude deletes mail again. What happened?**

The console change overrode your manifest. As soon as any feature is turned off in the Enterprise Admin Console, the console's list replaces the `disabled_features` list in the Claude for Outlook manifest, including your `mail.delete` entry.

You can't repair this by adding the entry in the console, because `mail.delete` can't be set there. While the console's list applies, Claude can delete mail for members who sign in to your organization.